**Case study: indexing a newspaper archive with Claude Mythos 5.2**

A verified organization wanted Claude Mythos 5.2 to read a 480,000-word archive and write an annotated index of about 200,000 tokens.

**Input.** The team's old rule of thumb was 750k words per 1M tokens, which gave 640k tokens. That ratio belongs to models released before Claude Opus 4.7. The current tokenizer, introduced with Opus 4.7, holds roughly 555k words or 2.5M Unicode characters in 1M tokens. The revised estimate was about 865k tokens, still under the model's 1M-token context window but with far less room than expected. (The separate figure of roughly 150k words per 200k tokens works out to the older ratio.)

**Output.** One synchronous Messages API call to Claude Mythos 5.2 returns at most 128K tokens of text, so the index could not come from one such call. An engineer suggested the `output-300k-2026-03-24` beta header, which permits up to 300k output tokens on the Message Batches API. Its supported models are Claude Opus 5.5, 5, 4.8, 4.7 and 4.6, Claude Sonnet 5.5, 5 and 4.6, and Claude Haiku 5.5. Claude Mythos 5.2 is not among them, so the team planned two requests of about 100k output tokens each.

**Cost per request.** At $8 per million input tokens and $40 per million output tokens, each request came to about $6.92 plus $4.00. Nobody needed the index immediately, so the team used the Batch API, whose 50% discount on input and output cut that to roughly $3.46 plus $2.00.